"Third-party app" is how Google classifies the Claude Console for Claude Models on Google Cloud (Anthropic managed), the Anthropic-run Claude API reached through a Google Cloud project. That classification puts the Claude Console under the app access settings that a Google Workspace or Cloud Identity administrator manages in the Google Admin console. Depending on those settings, Google can stop people before they get in. Anyone stopped this way stays unable to use the Claude Console until the administrator allows the app.